**Verifying an MCP App without a host**

A developer who has attached a UI to an MCP tool doesn't need Claude running to confirm that the server advertises it. An MCP Apps host learns about an interface in two steps, and each can be reproduced from a terminal with `curl` against the local server. First it looks at the tool's `_meta`, which tells it that a UI resource exists; that metadata comes back from `tools/list`. Second it downloads the HTML to render, which is the job of `resources/read`. The two replies show exactly what a host would receive.